Keeping access unchanged across the move to self-hosted Claude Managed Agents 0.20.0 takes preparation when your own authorization service stands in for the built-in roles. Rules that match by pattern each need a second look: in 0.20.0, permitting all `list` actions opens people's memories to one another. Rules and grants also need the renamed and split actions added before the server upgrade, with the old names left in place while a rollback remains possible, because the earlier release relies on them. To find the table of names, search the new archive's documentation for `authorizer@v1`.